# Self-test: true or false for the Claude API Java SDK

**1. A task budget is set on a `client.messages()` request.**

False. Task budgets are a beta feature and travel through `client.beta().messages()`. The budget sits inside the output config:

```java
.outputConfig(BetaOutputConfig.builder().taskBudget(BetaTokenTaskBudget.builder()...))
```

**2. Web search, tool search and the memory tool all require the beta client.**

False. All three are non-beta, along with user profiles, Agent Skills, cache diagnostics, generated files, programmatic tool calling and strict tool use. The beta path serves context editing, the MCP connector and task budgets.

**3. Strict tool use relies on `Tool` and `Tool.InputSchema`.**

True. Those are its two Java types, and it runs on the non-beta `client.messages()` path.

**4. The builder for a context editing strategy accepts `.inputTokensTrigger(N)`.**

False. No such method exists on the edit builder. In this beta feature the trigger is a separate object, a `BetaInputTokensTrigger`, which is built first and then passed to the edit's builder. Use `javap` on both classes to get the exact setter names.

**5. Checking `block.bashCodeExecutionToolResult()` is the whole job when collecting generated files.**

False. That call begins the chain, which continues with `r.content().bashCodeExecutionResultBlock()` on the result `r` and then `.content()`, whose items each expose `.fileId()`. A complete handler also looks at `block.codeExecutionToolResult()`. Generated files are a non-beta feature.